To see where each operation's hours came from, an estimator reads the hours-basis table, which lists rung, path, cutting-data basis, setup and run, range, variance and drivers operation by operation. That table sits on the internal cost-basis sheet, the sixth of seven deliverables. Before it come the intake form, sendable open questions, a provisional recommendation with what would change it, a per-line geometry estimate (or why none exists) and the customer-facing quote; after it comes the assumptions and exclusions list. Claude for Manufacturing's rfq-to-quote skill produces them in that sequence.